Noor manages a product team at a language-learning app, and a voice-practice feature is nearing launch. The company's privacy counsel wants the usual written assessment, laid out like the ones the company has produced before.

In the Privacy Legal plugin, listed on the Claude marketplace, the `pia-generation` component does this job. It generates a Privacy Impact Assessment (PIA) in house format for a new feature, product or processing activity. The format matches because the component uses the structure learned from the user's seed PIA, the sample assessment that the user supplied. Noor's voice-practice work counts as a new feature, so it falls within that scope. She or the counsel can start the component with a request such as "write a PIA", which the listing gives as one of its trigger phrases.